The code exchange is the step in Claude Platform Linked billing (beta) that delivers a customer's credentials to your app when you link that customer. It returns the customer's OAuth tokens together with a connection ID. The ID identifies a connection, which is the record tying the customer's Claude organization to one of your user profiles. You need the tokens and the connection ID in hand before you start using a separate credential for that customer.